**Consistent terminology: three terms and their rivals**

Consistent terminology is a content guideline for Agent Skills on Claude Platform: choose one term and keep it throughout the Skill's instructions. Three cases show good and bad practice.

| Always write | Do not mix with |
|---|---|
| API endpoint | URL, API route, path |
| field | box, element, control |
| extract | pull, get, retrieve |

Alternating among the words in a row is the inconsistent style to avoid. Holding to a single word helps Claude parse the instructions and follow them.